**Late result rejected on a message thread**

*The thread holds the original call, so my continue request doesn't repeat it. I open with a line of text, then the late `tool_result`. Response: ``unexpected `tool_use_id` found in `tool_result` blocks``. What does it want?*

In the Claude Messages API, this 400 means that the result isn't a call's first result and that no async call in `messages` has its `tool_use_id`. A late result is one that follows an earlier result of the same call.

When a message thread contains the call, placement is the fix: in the continue request's first message, put the late result before any text. Check the ID as well. If the `tool_use_id` is simply wrong, correct it to match the call's `id`.